Section 10.1.8 of the NIH/FDA clinical trial protocol template in the clinical-trial-protocol skill (Anthropic's healthcare repository) includes example text on monitors and site access. Following written Standard Operating Procedures (SOPs), monitors verify compliance with the protocol, International Conference on Harmonisation Good Clinical Practice (ICH GCP), and applicable regulatory requirements such as Good Laboratory Practices (GLP) and Good Manufacturing Practices (GMP). The investigational site provides direct access to all trial-related sites, source data/documents and reports, for monitoring and auditing by the sponsor and for inspection by local and regulatory authorities.